Nadia, a knowledge manager at a law firm, expected news about new community skills to appear in her team's chat channel. A week passes and nothing has been posted.

The likely gap is a prerequisite of the Legal Builder Hub plugin, part of Anthropic's `claude-for-legal` repository. The plugin's `registry-sync` agent watches registries for new and updated skills, weekly by default. Its Slack notifications require a Slack MCP server, a connector between the agent and Slack, configured in the user's environment.

When no Slack MCP server is configured, the agent writes its digest to a file. Nadia can read the digest from that file, or she can configure a Slack MCP server in her environment so that the `registry-sync` agent is able to send its notifications to Slack.